A school business manager is drafting next year's budget when the principal mentions a free AI tool for the staff. He wants to know how long "free" lasts, whether there is a deadline, and what conditions come attached. For Claude for Teachers, Anthropic's offering for US K-12 educators and districts, the deadline is June 30, 2027: signing up by that date gives a full year of free access. Three conditions accompany the offer. Extra usage limits apply. The prices shown do not include applicable tax. Prices and plans are subject to change at Anthropic's discretion. Anthropic lists both Claude for Teachers plans, the one for verified US K-12 teachers and the one for schools and districts, as free, so the manager can record the signup date and these three caveats together.